Good fits for the Claude Tag API fall into two groups. The governance group includes turning Claude on only in approved Slack channels and auditing Claude Tag settings. The automation group includes keeping configuration in version control, managing Claude Tag with Terraform, and having a script give a channel its tools. Claude Tag is Claude working as a Slack teammate. The API is in beta for Claude Enterprise organizations only, and some tasks, such as connecting a Slack workspace, remain in claude.ai.